Orchestration, where a frontier Claude model dispatches subtasks to lower-cost worker models, lost to a simpler option on two shapes of work: a single dependent chain, and work that fits in one context with no long cost tail. There, the orchestrator's model running alone at lower effort came out ahead in every case Anthropic measured. Those cases were DeepWideSearch and the harder BrowseComp set, both on earlier models. Independent external work reports the same pattern.